**What's the overall architecture of the vulnerability detection agent?**

*Someone pointed me to a Claude Cookbook notebook that hunts memory bugs in C. Is it one big agent or several?*

It is a four-stage pipeline built on the Python Claude Agent SDK, published April 22, 2026: threat model, find, triage, report. The threat model runs as one multi-turn `ClaudeSDKClient` session that writes `THREAT_MODEL.md`. The other three stages are one-shot `query()` calls: find hunts memory-safety bugs, triage verifies and re-scores them, and report emits JSON.

Claude Code's built-in file tools (`Read`, `Grep`, `Glob`) do the exploration. The notebook uses `claude-opus-4-7` against `canary.c`, a small file with planted bugs. Pointing the pipeline at any real target requires authorization to assess that code.